An IT administrator wants a small internal dashboard that shows how the company's Zoom account is split into groups and who belongs to each one. Nothing needs to change; the dashboard only displays data. The classic OAuth scopes reference in the Zoom plugin for Claude (`partner-built/zoom-plugin` in Anthropic's knowledge-work-plugins repository) lists a matching permission under its Zoom User category: `division:read:admin`, described as "View divisions". A scope is the named permission an app asks for through OAuth, and this one is associated with three APIs:

- List divisions
- Get a division
- List division members

Those three calls match the dashboard's needs. The administrator's app can list all divisions, fetch one in detail, and list the members of each, all under `division:read:admin`.